**Removed an install to free a CA slot. How soon can it come back?**

*We have two Docker Compose first hosts on one Claude Enterprise MCP tunnel, each on its own CA. I'd like to pull one out and restore it within the hour.*

That timing depends on the other certificate authority (CA). If it needs no replacement, add the install again straight away, and you're done. If it does need replacing, hold off until the procedure's last step is complete, because a new CA from the re-added install would take the room that the procedure needs under the two-CA limit.

Choose the install whose CA has expired or expires first. Before removing it, remove any hosts that you added to it.